**One credential mode per Zoom RTMS deployment**

A single Zoom RTMS deployment should use just one credential mode. The two options are OAuth credentials, which the standard `.env` keys associate with Meetings/Webinars mode, and Video SDK credentials, which serve RTMS with Video SDK sessions. This advice comes from `skills/rtms/references/environment-variables.md`, the RTMS reference file of the partner-built Zoom plugin for Claude in the GitHub repository anthropics/knowledge-work-plugins.